**Q: Since the Claude Science desktop app installs on our own machines, can we point its model calls at our cloud tenancy? And does Enterprise Frontier Safeguards work with it?**

Neither option is available. The Claude Science desktop app doesn't support inference through a third-party cloud platform or through your own cloud tenancy, and Enterprise Frontier Safeguards isn't available for it.

The app is client-side software that your organization installs and runs on computers it controls, while Anthropic provides the Claude models it calls. Even when Claude Science runs on a Linux server or virtual machine you control, Claude's inference runs on Anthropic's service.

Enterprise access to the standalone app ended on January 8, 2027, and other access ended on December 16, 2026.